# Questions and answers: EFS for customer traffic on the Claude API and AWS

Enterprise Frontier Safeguards (EFS) for customer traffic is meant for companies that serve Claude to their own customers. Eligible customers use supported models while their safety data sits in a bucket held by the company or by the customer. The feature is in beta, and a company needs Anthropic's approval to offer it.

**Which API carries EFS traffic?**
The Messages API. It is the single API with listed support, in beta, on all five platforms: the Claude API, Claude Models on Google Cloud (Anthropic managed), Amazon Bedrock (bedrock-runtime), Claude Platform on AWS, and Claude Models on Google Cloud (Google managed).

**Can I use an older Opus model on the Claude API?**
Yes, back to Claude Opus 4.5. The Claude API beta covers these models:

- Fable: Claude Fable 5.2, 5.1 and 5
- Opus: Claude Opus 5.6, 5.5, 5, 4.8, 4.7, 4.6 and 4.5
- Sonnet: Claude Sonnet 5.6, 5.5, 5 and 4.6
- Haiku: Claude Haiku 5.5 and 4.5

**Does Amazon Bedrock match that list?**
No. Amazon Bedrock (bedrock-runtime) supports EFS for customer traffic in beta with three models: Claude Fable 5.2, Claude Fable 5.1 and Claude Fable 5. You also begin there with the setup steps written for Amazon Bedrock.

**What about Claude Platform on AWS?**
It is a separate offering from Amazon Bedrock. Its Messages API support for EFS customer traffic is in beta too, and its model support is given as "All models".